**Q: Just upgraded to Claude Ultra and I'm learning to code against the Claude API. Does my plan give me anything toward API usage?**

Yes. On October 7, 2026, monthly API credits were added to three plans: Claude Max, Claude Ultra, and Claude Team. Your Ultra plan is one of them. Tutorials written before that date may not mention the credits.

There is a process for claiming them, which Anthropic explains in its guide titled "API credits for Max, Ultra, and Team plans". The announcement named those three plans only.